**My own local MCP server now says "Replaced by organization's server" and isn't running. Can I keep mine and use the company's too?**

Yes, by renaming yours. Claude Desktop on 3P shows that message when your local server has the same or a similar name as a managed MCP server, which is a connector that your organization deployed to your device. In that case Claude Desktop doesn't start your server.

Users can't remove a managed server, so the change happens on your side: rename your server in the file that **Edit config** opens. Since a similar name also triggers the replacement, choose a name that clearly differs from the organization's server name.